Contract review, NDA (non-disclosure agreement) analysis, GDPR (General Data Protection Regulation) compliance, legal drafting and jurisdiction-specific research are all legal workflows that a skill can be written for. A skill in this sense is a set of practitioner-authored instructions tied to a specific workflow. These five are the examples given in the Claude marketplace listing for the curated skill library of the Lawve AI plugin.